An organization with an account team at AWS, Google Cloud or Anthropic can ask that team about access to a restricted counterpart of Claude Fable 5.1. The alternative is an application to the Anthropic verification program covering its use case, such as the Cyber Verification Program. The model is offered solely to organizations verified through such programs. It brings the same capabilities as Claude Fable 5.1, with identical specifications and prices, and it is called Claude Mythos 5.1.